A Claude Code plugin's MCP (Model Context Protocol) configuration can hold servers of different types together. The plugin-dev toolkit's example combines a stdio local database server run with `node`, an SSE cloud API and an HTTP internal service with a bearer token header:

```json
{
  "local-db": {
    "command": "node",
    "args": ["${CLAUDE_PLUGIN_ROOT}/servers/local-db.js", "--db-path", "${CLAUDE_PLUGIN_DATA}/data.db"]
  },
  "cloud-api": {
    "type": "sse",
    "url": "https://mcp.example.com/sse"
  },
  "internal-service": {
    "type": "http",
    "url": "https://api.example.com/mcp",
    "headers": {
      "Authorization": "Bearer ${API_TOKEN}"
    }
  }
}
```